Where a Zoom Team Chat bot keeps per-user data depends on whether it is a simple bot or a production one. For production, the answer is a database such as PostgreSQL, MongoDB or Redis. During development, an in-memory Map or Object does the job, as in this declaration:

```javascript
const userState = new Map();
```

This split appears under State Management, one of the architecture lessons that the Zoom plugin for Claude draws from Zoom's official samples in its Team Chat samples reference.